An operations engineer has a script that posts Claude's replies to a team chat. Sometimes it posts a half-finished sentence such as "Now let me calculate…" and nothing follows. He has tried guessing from the wording whether a reply is final.

The Claude API gives a direct signal, the stop reason, which tells why a response ended. When Claude asks for tools to be run, the stop reason is `tool_use`. The Claude Cookbook tutorial on Programmatic Tool Calling (November 24, 2025) shows both cases in a regular tool calling run with claude-sonnet-4-6. The step that requested `get_custom_budget` opened with a text block and still stopped with `tool_use`. The later answer, which contained text only, stopped with `end_turn`.

His script can run the requested tools when it sees `tool_use` and post the analysis when it sees `end_turn`, without reading the wording at all.